Printing a finished bulk result gave the developer of a stargazing app a dump of nested structs, when all he wanted was the paragraph that Claude wrote about each constellation.

The job ran through Claude Platform's Message Batches API, which processes Messages API requests asynchronously. In the Go SDK, a successful outcome is an `anthropic.MessageBatchSucceededResult`, and its reply sits in `r.Message.Content` as a list of content blocks instead of a single string. The code ranges over that list, asserts each block to `anthropic.TextBlock`, and reads the `Text` field:

```go
switch r := result.Result.AsAny().(type) {
case anthropic.MessageBatchSucceededResult:
    for _, block := range r.Message.Content {
        if text, ok := block.AsAny().(anthropic.TextBlock); ok {
            fmt.Printf("[%s] %s\n", result.CustomID, text.Text)
        }
    }
}
```

Here `result` is one item from `client.Messages.Batches.ResultsStreaming`. The `ok` check skips any block that isn't text, and `result.CustomID` shows which constellation the paragraph belongs to.